**Q: I've built agents with shell access before, so I assume I need to add my own approval step for Bash calls in the StockPilot workshop. True?**

Not in this setup, according to the workshop's README. The StockPilot agent (Code with Claude 2026) runs in a Claude Managed Agents sandbox, an isolated container per session with no access to your machine. The README says of it: "That's the production-grade boundary; you don't need to gate Bash calls yourself." For the local-Bash equivalent of the F1 pattern, it points readers to Programmatic Tool Calling. F1 is the daily low-stock sweep, where the decomposed agent runs a few scripts over the CSV data in place of many tool calls.